Direct-application onboarding for Enterprise Frontier Safeguards (EFS) on Claude Platform takes one customer through five steps in order:

1. Create a user profile if the customer has none.
2. Send the application instructions and, when needed, an enrollment link.
3. Retrieve the user profile on a schedule to check its feature statuses.
4. Set up the customer's bucket and key.
5. Add the user profile ID to every request.

The platform serves the customer as a customer without EFS until the last step.